**My manager wants to know what I'd actually bring back from Anthropic's Level 2 security workshop. What are the takeaways?**

Anthropic says attendees of "Claude for Security Leaders, Level 2" leave with these things. The first is a threat model they can correct and reuse on every scan. The second is a repeatable way to check, rank and assign a scanner backlog. Third comes a fix workflow that ends in a tested, reviewed pull request. Finally, attendees get a sample Semgrep rule to adapt for their own code, along with a ranked list of every place the flaw lives in the workshop's practice app. That ranked list describes the practice app, while the Semgrep rule is the sample meant for adapting.